**So I submitted my first batch to Claude from a Go program, and now I'm just kind of staring at the terminal. What's the pattern for waiting on it?**

Poll. Fetch the batch in a loop with `client.Messages.Batches.Get`, stop when its `ProcessingStatus` equals `anthropic.MessageBatchProcessingStatusEnded`, and sleep between calls. Sixty seconds is a workable interval:

```go
for {
    batch, err = client.Messages.Batches.Get(ctx, batch.ID, anthropic.MessageBatchGetParams{})
    if err != nil {
        log.Fatal(err)
    }
    if batch.ProcessingStatus == anthropic.MessageBatchProcessingStatusEnded {
        break
    }
    fmt.Println("processing:", batch.RequestCounts.Processing)
    time.Sleep(60 * time.Second)
}
```

`batch.RequestCounts.Processing` is the number of requests still being processed, which gives your terminal something to show. Most Message Batches API batches complete within 1 hour, but allow for the 24-hour maximum.